`client.beta.files` is the beta SDK namespace for the Claude Files API, and earlier SDK releases send `files-api-2025-04-14` from it even with no beta names passed. Keeping it during migration works only on releases that stopped sending the header. Otherwise, drop `anthropic-beta: files-api-2025-04-14` and call `client.files` (C# and Go: `client.Files`; Java and Rust: `client.files()`; PHP: `$client->files`). Then replace `after_id`/`before_id` loops with `page`/`next_page` or auto-pagination helpers, and read `expires_at`. A Python list call on the stable namespace:

```python
client = anthropic.Anthropic()
files = client.files.list()
print(files)
```